Whether Claude Code is still working, is waiting for the user, or has finished is something a terminal can display, provided that the terminal implements the right protocol. Anthropic's coding tool added the support on its side in version 2.1.295. The mechanism is OSC 7501, which goes by the name Program Status Protocol.